Reviewing proxy logs, a network engineer spotted a new call to `api.anthropic.com` a few minutes after developers began coding each day. The company uses Claude Desktop as a third-party (3P) deployment, and she wanted to identify the call and learn how to control it.

It was the plugin list request. Claude Desktop v7.37095.0 (2026-11-24) changed local Code sessions in third-party deployments to request Anthropic's plugin list from `api.anthropic.com` within ten minutes of starting. Any one of these settings stops it:

- `disableAutoUpdates` set to `true`
- `disableNonessentialTelemetry` set to `true`
- `userPluginMarketplacesEnabled` set to `false`

Each of them stops automatic plugin updates as well as the request, so she should tell the developers before she applies one.